A retired surveyor, Walter, sets out to close his consumer Claude account. He logs in, clicks his name in the lower left corner, chooses "Settings" and then "Account." There he finds a note telling him to get in touch with Anthropic's team, and he wonders whether he has taken a wrong turn.

He has not. The usual route for Claude Free, Pro and Max accounts is to click "Delete Account" and follow the prompts, but in some scenarios the user has to contact Anthropic's team to have the account deleted. Nobody needs to guess whether that applies to them: when it does, it is noted in the account. Walter's next step is to contact the team as the note indicates. Since deletion is permanent and removes access to saved chats, he should export any data he wants beforehand.